The last step of a Claude API quickstart is to execute the program, and the command depends on the language of the Anthropic SDK in use. Rust code placed in `src/main.rs` starts with `cargo run`. A Ruby script goes through Bundler, as `bundle exec ruby quickstart.rb`. PHP needs only `php quickstart.php`. For Java, the build tool decides: a Gradle project uses `gradle run`, and a Maven project uses the longer command below.

```bash
mvn compile exec:java -Dexec.mainClass=QuickStart
```